# Exercise: spot the wrong line in three Anthropic SDK snippets

Each problem below quotes one faulty line from a Messages API request to Claude Opus 5.6. Decide what is wrong, then compare with the solution. (Organizations using zero data retention should check the data retention requirements before choosing that model.)

**Problem 1, TypeScript.** The setup step reads `npm install anthropic`.

*Solution.* The TypeScript SDK's package is scoped: run `npm install @anthropic-ai/sdk` and import from the same name.

```typescript
import Anthropic from "@anthropic-ai/sdk";

const client = new Anthropic();
const message = await client.messages.create({
  model: "claude-opus-5-6",
  max_tokens: 1024,
  messages: [{ role: "user", content: "Hello, Claude" }]
});
console.log(message.content);
```

**Problem 2, Java.** The code ends with `message.content`, without parentheses.

*Solution.* In the Java SDK the reply comes from a method, `message.content()`. The dependency, from Maven Central, is `implementation("com.anthropic:anthropic-java:3.27.0")`. `AnthropicOkHttpClient` is imported from `com.anthropic.client.okhttp`, and `MessageCreateParams` and `Model` from `com.anthropic.models.messages`.

```java
var client = AnthropicOkHttpClient.fromEnv();
var message = client.messages().create(MessageCreateParams.builder()
    .model(Model.CLAUDE_OPUS_5_6)
    .maxTokens(1024)
    .addUserMessage("Hello, Claude")
    .build());
IO.println(message.content());
```

**Problem 3, Ruby.** A developer coming from Java passes `maxTokens: 1024`.

*Solution.* The Ruby SDK's keyword is `max_tokens`, the same spelling that TypeScript uses. The gem is called `anthropic`, `bundle add anthropic` installs it, and the model constant sits under `Anthropic::Model`.

```ruby
require "anthropic"

client = Anthropic::Client.new
message = client.messages.create(
  model: Anthropic::Model::CLAUDE_OPUS_5_6,
  max_tokens: 1024,
  messages: [{ role: "user", content: "Hello, Claude" }]
)
puts(message.content)
```